**Keeping access to Claude when a work email domain is claimed**

To be able to sign in once a personal Claude account (Free, Pro, Max, or Ultra) on a work email closes under a Claude Enterprise domain claim, a user needs to be in the company's identity provider (IdP), because the Enterprise workspace uses the organization's single sign-on. The addition should happen before the deadline for choosing what happens to the account's personal data. Anyone still missing from the IdP should contact the company's IT admin to be added ahead of that date.